**Making the download dialog expected in an MCP App**

A confirmation dialog makes sense to a user who has just asked for a file. Claude shows its **Download file** dialog in response to an MCP App's save request, so the app, an MCP server's interactive UI, should time that request around the user. Two conditions apply: the user has clicked a control such as an export button, and the view (the rendered instance of the UI) is visible on screen. With both met, the view's script sends the request through `app.downloadFile`.